Two jobs read the same IP allowlist, and each prepares a different addition. The first write succeeds and the stored list moves on. The second still carries the old `ip_ranges_version` and would alter the list, so the Claude Admin API (beta) saves none of it. The second job should fetch the current list, apply its addition there, and submit that. The status code signaling this mismatch on `POST /v1/organizations/ip_allowlist` is 409.